`settings.environment_id` on the Claude Tag channel or workspace data source is where Terraform exposes the `ccpool_` ID of a stored restricted runner pool. Copy that ID into `environment_id` in the `settings` of the matching resource, because a channel or workspace that stores such a pool must name it there. The requirement also appears later on: once an organization owner moves a channel or workspace onto a restricted pool, each apply fails until `environment_id` names the pool. The Claude Tag API is in beta and limited to Claude Enterprise organizations.